The event types `workflow_run.created`, `workflow_run.status_ended`, `agent.custom_tool_use`, `session.status_idle` and `session.status_terminated` are all that a basic client dispatches on when it follows dynamic workflow runs in Claude Managed Agents (beta). A run is work the agent starts for a job with many pieces, such as hundreds of documents. The first two events record which runs are open, the third prompts the client to answer a custom tool call, and the last two decide when to stop. All five arrive on one session event stream, and the client contains no orchestration code.